The `betas` argument of `client.beta.messages.batches.create` in the Python SDK carries the header that enables extended output, a beta limited to the Message Batches API. Both request types are imported from `anthropic.types.beta` modules. This batch asks Claude Opus 5.5 for up to 300,000 tokens:

```python
import anthropic
from anthropic.types.beta.message_create_params import MessageCreateParamsNonStreaming
from anthropic.types.beta.messages.batch_create_params import Request

client = anthropic.Anthropic()

message_batch = client.beta.messages.batches.create(
    betas=["output-300k-2026-03-24"],
    requests=[
        Request(
            custom_id="long-form-request",
            params=MessageCreateParamsNonStreaming(
                model="claude-opus-5-5",
                max_tokens=300_000,
                messages=[{"role": "user", "content": "Draft a book-length history of sailing."}],
            ),
        ),
    ],
)
print(message_batch)
```

Claude Opus 5.6 and Claude Sonnet 5.6 would fail at this `max_tokens` value.